**Q: I administer a third-party deployment of Claude Desktop. I'm assuming `builtinBrowserBlockedDomains` shuts off everything local for the built-in browser, both network devices and apps on the user's machine. Correct?**

Only half of that holds. On third-party deployments of Claude Desktop, admins can use `builtinBrowserBlockedDomains` to block the built-in browser's access to devices on the network, but the setting cannot block access to local apps, meaning apps on the user's own computer. Separately from that admin setting, the built-in browser asks the user the first time an HTTPS site tries to reach an app on their computer or a device on their network. The user's decision is kept in the per-site Local network access setting in the browser's menu.